A founder prototyping a fitness-studio product sends Claude this prompt and gets a plain page with a couple of charts:

```text
Create an analytics dashboard
```

She had hoped for something rich and keeps rerunning the request, expecting the model to guess her ambition.

Anthropic's guidance for current Claude models, including Claude 4.6 and later models and Claude Haiku 4.5, is to ask explicitly when more is wanted than the task strictly requires. Relying on the model to infer that from a vague prompt is the less effective route. The more effective version states the extra scope:

```text
Create an analytics dashboard. Include as many relevant features and interactions as possible. Go beyond the basics to create a fully-featured implementation.
```

The two added sentences tell Claude that breadth of features and interactions is part of the request, which the short prompt left unsaid.